**Leave the unfinished block behind**

It can seem natural to return everything from a paused Claude response, including the partial text in `incomplete_content`. The application omits that part, because the Claude API replays incomplete blocks on its own once it receives the resumption token. What the application does send is the same request as before, an assistant message made of the complete blocks, and the token in `resumption`. These are the resume rules of Resumable Messages (beta).